# Design note: what Claude Desktop shows, hides and sends

Several Claude Desktop changes from June and July 2026 concern the visibility of information. They fall into three groups.

**Hidden until someone acts.** In the Code tab, v1.17377.1 (2026-06-30) made masking the default for API keys and tokens in the transcript, and the user clicked an eye icon to see them. On third-party (3P) deployments, v1.15962.0 (2026-06-25) added `otlpContentCapture`, a managed setting for an organization's OTLP (OpenTelemetry Protocol) collector. Admins had to opt in to send specific categories unredacted: user prompts, assistant responses, tool inputs, tool outputs, and raw API request/response bodies.

**Explained before it happens.** Cowork in v1.15962.0 displayed a one-time prompt describing what workflows do before Claude ran a dynamic workflow.

**Reported where the user is looking.** Three changes belong here.

- The Code tab's live preview in v1.18286.0 (2026-07-02) reported connection and loading status, covering a page that never finished loading and a server that overloaded itself with requests. It gained Back, Forward and Reload/Stop controls and could close other preview tabs.
- For third-party inference providers and connectors, v1.17377.1 raised a sign-in prompt no matter which credential type expired. Connector authentication errors surfaced both in Settings and inline in chat with a Reconnect action, while background Code sessions remained signed in through a credential refresh.
- On 3P deployments, the `/usage` card in v1.18286.0 added a breakdown by model family, source attribution and usage tips.